A robotics workshop hosts its agent's environment on its own hardware. The wish list for a recurring overnight job has three items: remember notes between nights, read an uploaded parts spreadsheet, and open the firmware repository on GitHub.

A scheduled deployment in Claude Managed Agents (beta) starts such sessions on a cron schedule and optionally accepts files, GitHub, memory stores and vaults. The type of environment decides which of them are available. `file` and `github_repository` resources require a cloud environment, so the spreadsheet and the repository cannot be attached while the deployment targets a self-hosted environment.

A memory store can be attached in the self-hosted case. The developer must do it through the API or an SDK, since the deployment form in the Claude Console does not currently offer memory stores for self-hosted environments.